**Decision guide: tool and network access for a Claude Managed Agents agent (C# SDK, beta)**

*Does the job need the web?* If it doesn't, disable both web tools. In the agent toolset, `BetaManagedAgentsAgentToolset20260401Params`, the `Configs` list takes per-tool settings. Add `new BetaManagedAgentsWebFetchToolConfigParams { Enabled = false }` and `new BetaManagedAgentsWebSearchToolConfigParams { Enabled = false }`. Enable them only for work that depends on the web.

*Does the environment need extra network reach?* A cloud environment configured with `Networking = new BetaLimitedNetworkParams()` has limited networking. Three properties are there for jobs with a specific need: `AllowedHosts`, `AllowPackageManagers` and `AllowMcpServers`. Set one when the job calls for it and skip it otherwise.

*Which permission policy should the toolset default to?* A permission policy governs approval of tool calls, and the toolset's default goes in `DefaultConfig`:

```csharp
DefaultConfig = new() { PermissionPolicy = new BetaManagedAgentsAutoPolicy() },
```

With this `auto` policy, a tool call may pause until you approve it. Choose it knowing that the loop reading the session's event stream has to answer those pauses.

*Does the agent have custom tools?* A custom tool is declared with `BetaManagedAgentsCustomToolParams`. It runs with no approval step unless it has a `PermissionPolicy` of its own. When a custom tool should be gated, set the policy on that tool.

These choices are made on two different resources. Web tools, the toolset policy and custom tools belong to the agent's definition, while the network settings belong to the environment's `Config`.